`description` is the part of a Claude API tool definition to expand when invalid tool calls show up during development. An invalid call, such as one that omits required parameters, usually means Claude didn't have enough information to use the tool correctly. The best approach at that stage is to write more-detailed `description` values and then try the request again. A second option exists as well: continue the conversation by returning a `tool_result` block with `is_error` set to `true` that states the problem.